A test tells you about your new workspace only if it's sent to that workspace. When you begin checking Enterprise Frontier Safeguards (EFS, a beta feature) on Claude Models on Google Cloud (Anthropic managed), write test requests with nothing sensitive in them and point them at the workspace you created for EFS. Once testing is done, the requests that EFS is supposed to cover need the same targeting, every one of them. In both stages, the value to use is the new workspace's ID.